A product manager at a staffing agency has forty recorded tasks for Claude to repeat. Some must be followed to the letter, some run on pages that keep changing, and a few are so long that they are slow and expensive. One setting for all of them seems wrong.

Anthropic's "Best practices for computer and browser use with Claude" (May 13, 2026) suggests supporting a strictness parameter, included in the context prompt sent when a recorded demonstration is played back. Not every workflow needs the same adherence to the recording, and some are long enough that their input tokens degrade latency and increase cost.

The parameter has three modes. Strict follows the steps exactly and stops to report if the UI has changed too much. Adaptive uses the demonstration as a guide. Goal-oriented focuses on the end result and treats steps as hints. The suggestion covers the Claude 4.6 family and Opus 4.7.